**Q: We run Claude Code on Bedrock with an older local MCP server. Which protocol version does it negotiate, and what happens if my server doesn't understand the check?**

Claude Code 2.1.292 (October 6, 2026) changed local (stdio) MCP server connections to negotiate protocol version 2026-07-28 by default. That applied to every install, including Bedrock, Vertex and Foundry, so yours is covered. To opt out, set this:

```
MCP_PROTOCOL_NEGOTIATION=legacy
```

The same release improved startup for stdio servers that ignore the newer protocol check. After one slow connect, Claude Code remembers such a server for 7 days and connects to it the older way, without the wait. If your server ignores the check, expect that one slow connection before the faster startups begin.